**We've shipped a few Unity apps and now want a demo room where a presenter runs the show over Zoom video. What would change who's on stage or in the spotlight?**

Event callbacks do that job in the "Product demo theaters" scenario. It is one of five Unity scenarios for the Zoom Video SDK in the `video-sdk` skill of the partner-built Zoom plugin for Claude, which Anthropic's `knowledge-work-plugins` repository hosts. The scenario describes interactive demo rooms controlled by the host, which corresponds to your presenter. An event callback is code that runs when an event occurs, and in this pattern the callbacks drive three kinds of state: the stage, the spotlight and the audience.